**Stopping members from making their own skills in Claude**

Some Claude Team or Enterprise organizations want members to rely on provisioned skills instead of building their own. Members can normally create skills and upload skill files to a personal list, but both can be blocked without removing provisioned skills or Anthropic's built-in ones, which members keep enabling and using. The control is "User-created skills", turned off under Organization settings > Plugins & skills on the "Policy" tab.